`webrtc: true` is the option passed to `client.init()` that enables WebRTC mode in the Zoom Video SDK for Web. According to the video-rendering guide in the Zoom plugin for Claude, this mode is required for HD video at 720P or 1080P. Once the client is initialized with it, the app can request higher qualities such as `VideoQuality.Video_720P` when attaching a user's video.

```javascript
await client.init('en-US', 'Global', {
  patchJsMedia: true,
  webrtc: true,  // Required for HD video
});

const element = await stream.attachVideo(userId, VideoQuality.Video_720P);
```